**Design note: where `_meta` is optional and where it is required in MCP 2026-07-28**

Anyone writing serializers for the Model Context Protocol (MCP) should not treat `_meta` as one uniform field. In schema version 2026-07-28 its type and its optionality depend on the object that contains it.

On `TextContent`, the block for text provided to or from an LLM, `_meta` is an optional `MetaObject`. The required part of that block is just `type: "text"` and the `text` string holding the message content; `annotations` for the client is the other optional field.

Resource text behaves the same way. This `TextResourceContents` object for a text file is complete without any `_meta`:

```json
{
  "uri": "file:///example.txt",
  "mimeType": "text/plain",
  "text": "Resource content"
}
```

The situation differs for `CompleteRequestParams`, the parameters of the `completion/complete` request through which a client asks a server for completion options. There `_meta` is a `RequestMetaObject` and it cannot be omitted. It is one of three required fields, together with `ref` and `argument`. The only optional field in those params is `context`.

The schema's completion examples fill the request `_meta` with three keys, giving the protocol version, the client's name and version, and an empty capabilities object:

```json
{
  "io.modelcontextprotocol/protocolVersion": "2026-07-28",
  "io.modelcontextprotocol/clientInfo": {
    "name": "ExampleClient",
    "version": "1.0.0"
  },
  "io.modelcontextprotocol/clientCapabilities": {}
}
```

A client implementation can skip `_meta` when it has nothing to attach to a text block, but its code for building `completion/complete` params has to emit `_meta` on every request.